**invoice-chase: the Airwallex account name check**

The invoice-chase skill in Anthropic's small-business plugin notes that the Airwallex tool `get_account_details` can return a legal name that does not match the owner's business, even while the account nickname does match. The skill tells Claude to confirm the account by its nickname or identifiers before treating it as the wrong account. A mismatch in the legal name alone is not a reason to stop the run.